**`content_scan` and plugin content scanning**

`content_scan` is the Claude Enterprise Plugins API field that reports the result of content scanning for a plugin version. Content scanning is an organization setting in claude.ai. While it is on, newly stored versions are scanned, apart from some that claude.ai exempts. An unscanned version, for example one stored before scanning was enabled, has `content_scan: null`. Organizations that use customer-managed encryption keys or zero data retention are not offered scanning.